**Q: What is the SEO Toolkit & AI Visibility - Automations.app plugin, in short?**

It is a plugin listed in the Claude marketplace on claude.com. According to its listing, SEO Toolkit & AI Visibility - Automations.app provides 120 SEO, AEO and GEO skills, which cover four areas: search measurement, technical SEO, content and AI visibility. Among the skills that the listing names are `agency-data-scope-register`, `ai-citation-evidence-scoring`, `ai-crawler-policy-matrix` and `ai-entity-fact-reconciliation`, and each of these comes with a short statement of its purpose and the inputs it works from.